**Adding text beside Claude Code's spinner without replacing it**

A spinner reading `Thinking · tool calls: 2…` is Claude Code's normal spinner with extra words from a mod, a plugin with a JavaScript or TypeScript hooks module (Claude Code v2.1.287 or later). The mod handles the `ui.render` event for the `Spinner` component, copies the event and its props, and forwards the copy through `next` so the standard drawing still happens. The one prop it changes is `suffix`.

```javascript
let calls = 0 // increased elsewhere in the mod

export function register(on) {
  on('ui.render', { component: 'Spinner' }, async ($, e, next) => {
    return next({ ...e, props: { ...e.props, suffix: ' · tool calls: ' + calls + '…' } })
  })
}
```